**Q: `/ai-inventory` finds an Article 5 match. Then what?**

In the ai-governance-legal plugin (repository anthropics/claude-for-legal), the `/ai-inventory` skill gives Claude three instructions for an AI system that matches a prohibited practice under Article 5 of the EU AI Act. Claude is to set the system's risk tier to `prohibited`, flag the use case as stop, and route it to the governance team's prohibited-practice workflow. Article 5 is the first check in the tier step of the classification walk-through, ahead of the Annex III high-risk areas. The skill's list of prohibited practices is a set of summaries tagged for verification against the current AI Act text, and the lawyer owns that verification.